**Our agent prototype works well on Claude Opus 5.6. Now my manager wants it cheaper. What should we test, and how do we pick a winner?**

You began in the right place, since Claude Opus 5.6 is the recommended first choice for most agent workloads. From there, run two kinds of experiments. One keeps Claude Opus 5.6 and lowers the effort level. The other swaps in a lower-cost model, either Claude Sonnet 5.6 or Claude Haiku 5.5. Claude Sonnet 5.6 lists at $2 USD input and $10 USD output per million tokens, half of the $4 and $20 for Claude Opus 5.6.

Choose by cost per completed task, not by those list prices: for each option, compare what you spend to get a task finished.